**I wipe the temp folder between cases in my Claude agent eval. Does that count as a clean trial?**

Only partly, because files are one of five kinds of leftover. A clean trial means that every (case, rep) begins in a fresh environment with none of these remaining from a previous trial:

- files
- rows
- git history
- environment variables
- cached results

Note the unit as well. A (case, rep) is one repetition of one test case, so the reset has to happen between repetitions of the same case too, not only when you move to a new case. Anything that survives can alter another trial's score, hand an agent hints from an earlier run, or make results depend on execution order.